An embedded developer, Jun, builds into `/tmp/build` and deploys with `kubectl`. He wants commands run by Claude Code to write to both locations and needs the exact syntax.

The setting is `sandbox.filesystem.allowWrite`, an array of path strings. Paths use the sandbox prefixes: `/` is absolute, `~/` is relative to the home directory, and `./` or no prefix is relative to the project root in project settings or to `~/.claude` in user settings. It can go in any settings file (user, project, local or managed), though project and local settings have limits. Left unset, which is the default, sandboxed commands keep the default write access. Jun's `settings.json` lets the build write under `/tmp/build` and lets `kubectl` update his kubeconfig:

```json
{
  "sandbox": {
    "filesystem": {
      "allowWrite": ["/tmp/build", "~/.kube"]
    }
  }
}
```